**Must every tool be marked for caching individually?**

*I assumed each tool needs its own cache flag. True?*

One marker is enough. In the Claude Messages API, add `cache_control` to the last entry of `tools`, beside `name`, `description` and `input_schema`:

```json
{
  "tools": [
    {
      "name": "get_weather",
      "description": "Get the current weather in a given location",
      "input_schema": {
        "type": "object",
        "properties": { "location": { "type": "string" } },
        "required": ["location"]
      }
    },
    {
      "name": "get_time",
      "description": "Get the current time in a given time zone",
      "input_schema": {
        "type": "object",
        "properties": { "timezone": { "type": "string" } },
        "required": ["timezone"]
      },
      "cache_control": { "type": "ephemeral" }
    }
  ]
}
```

In this request fragment, prompt caching stores `get_weather` and `get_time` together as one prefix. The marked tool and every tool defined ahead of it are included.